**Block reads outside workspace folders** is a Claude for Government setting under Sessions and access, added in release 2026.09.25.1. It applies to Claude's file tools in a Claude Desktop Code session. The setting stops those tools from reading anything outside the session's project folder and the Allowed workspace folders.